# Dictation or voice mode: choosing a way to talk to Claude

Two Claude features accept speech, and they serve different needs. The choice depends on what you want back and whether the conversation should be spoken in both directions.

**Choose dictation when you only want to skip the keyboard.** In Claude for iOS and Claude for Android, dictation lets you speak a prompt instead of typing it. Your speech is converted to text, you send that written prompt, and Claude answers in writing. Someone who has a long question about a recipe and wants to read the ingredient list afterward is well served by dictation.

**Choose voice mode when you want a spoken exchange.** Voice mode is a full conversation out loud: you talk to Claude and Claude talks back. It can also use the tools you have connected. A person who wants to hear the answer needs voice mode, because a dictated prompt gets a text reply.

| | Dictation | Voice mode |
|---|---|---|
| What you do | Speak a prompt that becomes text | Talk to Claude |
| How Claude replies | In text | By speaking |

Your plan does not limit the dictation option. Every Claude user has it, on Free, Pro, Max, Ultra, Team and Enterprise. Language carries one condition: dictation's support for languages other than English is in beta.